**Writing a bulk-edit script for our Claude Managed Agents agents. What should it send, and which failures should I plan for?**

Send only the fields you're changing, because omitted fields are preserved. An update that supplies just `description` leaves the system prompt, tools and model as they were. In Claude Managed Agents (beta), an update generates a new version of the agent when the configuration changes, and the Python SDK response exposes it as `updated_agent.version` after `updated_agent = client.beta.agents.update(...)`.

Plan for these failures:

- The API rejects updates to archived agents, so have the script skip them.
- A request can fail with a 429 error when too many writes reach the same agent at once.
- If you supply `version` and it doesn't match the agent's current version, the request returns a 409.